A synchronous transcription request to Zoom has two required top-level fields, `file` and `config`. What comes back contains four keys: `request_id`, `duration_sec`, `model` and `result`. This request and response shape belongs to `POST /aiservices/scribe/transcribe`, the one endpoint of Zoom AI Services Scribe that is not part of the batch job group. The partner-built Zoom plugin in Anthropic's knowledge-work-plugins repository documents it in the API reference of its scribe skill.